Regular internal hackathons were the method one education company used to compare AI models from Google Research, Meta, OpenAI and other developers. Its engineers concluded that Claude, with no version specified in Anthropic's case study, consistently outperformed the other models. That verdict was relayed by Tim Novikoff, speaking about the engineering team at the company he founded, the elementary-school AI tutoring platform Super Teacher.